Annotations in a GitHub pull request's **Files changed** tab are where Code Review, Claude's managed review service, shows a finding that has a line but wasn't posted as an inline comment. The annotation sits on the lines concerned. Its color reflects severity: Important findings (bugs to fix before merging) are red, nits (minor issues) are yellow, and pre-existing bugs are gray.